**Delete, replace or keep: sorting request code for Claude Opus 5.6**

Migrating Python Messages API code to Claude Opus 5.6 is largely a matter of sorting lines into three piles.

**Delete**

- `temperature`, `top_p` and `top_k`, if you come from Claude Opus 4.6, 4.5 or 4.1. Default values offer no protection, because the request can still return a 400 error. Steer behavior with the prompt.
- Schema keywords that aren't part of JSON Schema, wherever you use structured outputs (schema-bound JSON) or strict tool use (schema-bound tool inputs). Most of them cause a 400 error. Altering a tool's schema counts as editing earlier turns, so prefer to make the change in new conversations.

**Replace**

- A schema dictionary passed as the deprecated `output_format` parameter, found in code from Claude Opus 4.5 or 4.1. From Python SDK v1.0 on, it raises a `TypeError`, and its value moves to `output_config.format`.
- The computer use tool, which lets Claude operate a screen. On the Claude API, the call leaves `client.beta.messages` and loses the beta header, `name` and display dimensions:

```python
# Claude Opus 5
client.beta.messages.create(
    model="claude-opus-5",
    max_tokens=4096,
    betas=["computer-use-2025-11-24"],
    tools=[{"type": "computer_20251124", "name": "computer",
            "display_width_px": 1024, "display_height_px": 768}],
    messages=[{"role": "user", "content": "Open the display settings."}],
)

# Claude Opus 5.6
client.messages.create(
    model="claude-opus-5-6",
    max_tokens=4096,
    tools=[{"type": "computer_toolset_20260801"}],
    messages=[{"role": "user", "content": "Open the display settings."}],
)
```

The agent loop that executes the actions needs its own update as well.

**Keep**

- A Pydantic model passed as `output_format` to `parse()` or `stream()`. The Python SDK translates it to `output_config`, so it needs neither an edit nor a beta header.